Naming a new object works in two ways in Rust code for Claude Managed Agents (beta). An environment gets its name as a constructor argument, as in `EnvironmentCreateParams::new("my-dev-env")`. An agent gets its name and model from builder methods, starting at `AgentCreateParams::builder()`. The system prompt and tools (`toolset` below, built beforehand) come later in the chain, once `.build()` has been called.

```rust
let base = AgentCreateParams::builder().name("Coding Assistant").model("claude-opus-5-6").build();
let params = base.system("You are a helpful coding assistant.").add_tool(toolset);
```